A developer at a translation agency keeps two plugin folders on disk, one inside her project and one elsewhere on the machine. She has been pasting their contents into prompts for her TypeScript Agent SDK app and wants them loaded properly.

The SDK loads plugins through `SdkPluginConfig` objects:

```typescript
type SdkPluginConfig = {
  type: "local";
  path: string;
  skipMcpDiscovery?: boolean;
};
```

She adds one object per plugin directory to the `plugins` list:

```typescript
plugins: [
  { type: "local", path: "./my-plugin" },
  { type: "local", path: "/absolute/path/to/plugin" }
];
```

The `type` must be `'local'`, because only local plugins are currently supported. A relative `path` resolves against the `cwd` option when the session starts, and loading mid-session with `addPlugins` requires an absolute path. The optional `skipMcpDiscovery` flag stops the SDK from reading the plugin's `.mcp.json` or manifest `mcpServers`.